**Which servers am I already signed in to?**

Ravi, a support engineer, tests a dozen customer MCP servers each week and has lost track of which ones have a saved login on his laptop. He has been hunting through hidden folders to find out.

The MCP Inspector CLI answers this with `--list-stored-auth`:

```bash
mcp-inspector --cli --list-stored-auth
```

The command prints `{ oauthStatePath, storedServerUrls }` and exits without connecting to any server. `oauthStatePath` is the location of the OAuth state file, and `storedServerUrls` lists the server URLs with stored auth.

The path is useful because it can vary. The Inspector resolves it from `MCP_INSPECTOR_OAUTH_STATE_PATH` first, then `<MCP_STORAGE_DIR>/oauth.json`, then the default `~/.mcp-inspector/storage/oauth.json`. The web, CLI and TUI clients all resolve it the same way.